Step 3 of the `dsar-response` skill, part of Anthropic's privacy-legal plugin, locates the data covered by a Data Subject Access Request (DSAR). Claude walks the systems list kept in the practice CLAUDE.md and records, for each system, whether it was queried, whether data was found and what was found. The skill's table has rows for the production database, analytics (e.g., Mixpanel, Amplitude), support tickets (e.g., Zendesk), CRM (e.g., Salesforce, HubSpot), email marketing (e.g., Marketo), logs, backups and third-party processors. Backups are noted as usually exempt from deletion, and processors may need to be notified for deletion.